A records office manager notices that five clerks have each built or uploaded their own skills in Claude Desktop for the same filing task, and the results no longer match. He asks the Claude for Government administrator to stop home-made versions from multiplying.

The control is "Let members create skills", which release 2026.09.15.1 added under Config > Integrations. It is on by default, which explains why the clerks needed nobody's permission. Turning it off stops members from creating or uploading skills of their own in Claude Desktop.

The administrator opens Config > Integrations and switches "Let members create skills" off. That one setting covers both routes, creating a skill and uploading one.